**Does Claude Code hold back `HOME` from cached server settings too?**

Yes, in Claude Code v2.1.223 or later. With server-managed settings (organization configuration that Team and Enterprise clients fetch from Anthropic's servers), some variables in the cached `env` block wait until the server confirms the payload for the session. In v2.1.223 or later, that set also covers selectors for credential sources and configuration directories: the Workload Identity Federation variables such as `ANTHROPIC_FEDERATION_RULE_ID` and `ANTHROPIC_IDENTITY_TOKEN`, the selectors `ANTHROPIC_PROFILE` and `ANTHROPIC_CONFIG_DIR`, and the operating-system directory variables `HOME`, `XDG_CONFIG_HOME`, `APPDATA`, and `USERPROFILE`. These join the proxy, TLS, routing, credential and `CLAUDE_CONFIG_DIR` variables that are also withheld. Endpoint-managed settings from MDM or `managed-settings.json` don't get this treatment.